Viewing and managing Zoom Phone information across all sub accounts falls to one classic OAuth scope, `phone:master`. Reading and writing are both included: an app holding it is associated with APIs that fetch data, like "Get phone account settings", and APIs that change it, like "Update phone account settings". The partner-built Zoom plugin for Claude records this long API list under the Phone heading of its file `skills/oauth/references/classic-scopes.md`.